Credential expiry on a Claude Enterprise MCP tunnel stops traffic in three cases: requests fail once the connect token, the server certificate, or the certificate authority (CA) has expired. The fourth credential, the setup token, is different. It serves the setup component when managing the tunnel's CAs, and an install that is already running has no need of it, so its expiry is not among the causes of failed requests.